**Q: I'm looking at a biotech ahead of a trial readout. Do I need one tool for the science and another for the financials, or can Claude handle both?**

Claude Opus 5.5 can handle both in one analysis. Give it the company's SEC filings, the clinical trial protocol and the patent documents, and it reads across them simultaneously. It evaluates the science and the trial design, models the financials, and reasons through the dependencies between the documents. A regulatory request disclosed in the annual report (the 10-K), for instance, can be followed through to the revenue timeline and the cash runway. Claude is a research tool, not a financial advisor, so consult a qualified financial professional before making an investment decision based on the results.